A status board at a robotics startup rebuilds the state of every security sign-off in its Claude organization by replaying events from the start. It shows "unchanged" wherever it finds no event, and one tile disagrees with the Security posture page.

Replay alone cannot be trusted here. The Compliance API's Activity Feed records changes to attestations, the values saved for security controls, but a missing activity does not mean nothing changed. Changes from before the feed began recording these activities for the organization are missing. So are changes made while the Compliance API was off, and the feed never adds either kind later. Rarely, a change of any kind goes unrecorded.

The board should take current results from the Security posture results endpoint and use the feed as history. When joining the two, it must allow for unmatched rows, since that endpoint can omit a control that an activity names.